**Typing when a prompt appears**

Adaeze, a backend developer, reads a plan from Claude Code and begins typing an objection while "Yes" is still highlighted. In VS Code she has a related annoyance: prompts pop up while she is halfway through a sentence.

Claude Code 2.1.341 (December 9, 2026) addressed both. It improved plan approval so that if you start typing while "Yes" is selected, your words go to Claude as feedback. Adaeze can write her objection without first moving the selection.

In VS Code, the same release changed permission prompts and questions to leave the keyboard in the message box. When one appears, she can keep typing her message and deal with the prompt afterward.